Aiko's company switched monitoring vendors last month, and she suspects that the Anthropic organization still has an entry pointing at the old one. She maintains the company's Rust automation scripts and wants to see every configured entry, then drop the stale one.

In the Anthropic Rust SDK, these entries are telemetry destinations. `client.organization().telemetry_destinations().list(TelemetryDestinationListParams)` calls `GET /v1/organizations/telemetry_destinations` and returns `Page<TelemetryDestination>`, which lets Aiko review what exists. On the same resource, `delete(TelemetryDestinationDeleteParams)` calls `DELETE /v1/organizations/telemetry_destinations/{destination_id}` and returns `DeletedTelemetryDestination`.

```rust
// list_params: TelemetryDestinationListParams
client.organization().telemetry_destinations().list(list_params).await

// delete_params: TelemetryDestinationDeleteParams
client.organization().telemetry_destinations().delete(delete_params).await
```

Because the delete path names one `{destination_id}`, each call removes one destination, and Aiko runs it only for the entry tied to the old vendor.